For a satellite-imaging startup's weekly review, a developer wants a list of only the domains that were added, edited or removed in Claude's Slack setup. Her first filter also pulls in rows about stored logins.

Domain entries in a Claude Tag Bundle share the Activity Feed's rule events with credentials. Adding an entry records `ccr_agent_proxy_rule_created`, changing it records `ccr_agent_proxy_rule_updated`, and deleting it records `ccr_agent_proxy_rule_deleted`. Each holds the entry's `id` in `rule_id` and leaves `injected_credential_id` unset.

She can collect the `rule_id` values of `ccr_agent_proxy_rule_created` events in which `injected_credential_id` is unset, then keep the later rule events with those values. Entries added while the Compliance API was off have no creation event. The Claude Tag API, in beta, is available to Claude Enterprise organizations only.